**Worked Example: From a Monthly Recap to the Cause of a Drop**

Consider an analyst who reports on a site tracked with Google Analytics 4 (GA4) and who uses the Google Analytics Skills by PaidSync.ai plugin. The scenario is hypothetical, and it shows how three of the plugin's skills address different parts of one problem.

The analyst begins with `ga4-results-recap`, which writes a plain recap for a week, a month or a quarter. For the month just ended, the recap compares five measures (sessions, users, engaged sessions, key events and revenue) with the period before and with last year. The breakdowns include channel, campaign and landing page. Suppose it shows that key events fell.

Finding out why is the job of `ga4-traffic-drop-diagnosis`, which handles drops in sessions, users or key events. One question it addresses is whether the fall is genuine or whether tracking broke. The skill also pins down the exact day the decline began and shows which channels, devices, countries and landing pages carry it. Changes to consent and to tags are among the things it looks at.

Suppose the analyst also wants to know whether paid campaigns are producing anything. For that, `ga4-paid-traffic-quality` finds paid traffic that GA4 shows as wasted. It picks out paid sessions that have low engagement or no key events, organized by source, medium, campaign and landing page. The same skill looks for bot-like bursts and for campaigns GA4 cannot name.

In this example, the recap states what changed, the diagnosis locates when and where the drop happened, and the paid traffic skill examines the paid sessions.